**Nothing of ours in the list**

After a dropped connection, a staffing firm's developer inspects the history of an interview-prep plugin and sees no entry from her update. She hesitates, because the first request might still show up late.

For a failed Create a version request, the Plugins API on Claude Platform gives a clear next step. List the plugin's versions and look at those newer than the `latest_version_id` recorded before the upload. If none of them is yours, send the upload again.

Her worry describes a real outcome: if the first attempt is stored after all, the plugin ends up with two identical versions. No endpoint accepts an `Idempotency-Key` to prevent that, and a single version cannot be deleted. Wait with backoff between uploads, and at a limit of your own, stop and contact support with the `request_id`.